**Q: Claude API, listing an org plugin's installation settings: oldest first, right?**

No, it is the other way round. List Plugin Installation Settings returns an organization-owned Plugin's installation settings with the most recently created first. These settings say which members the Plugin is for. The endpoint is a `GET` request with the Plugin's ID in the path:

```
GET /v1/organizations/plugins/{plugin_id}/installation_settings
```

Of the three Installation Settings endpoints in the Claude API, this is the only one whose path stops at `installation_settings`. The endpoints that set a setting (`POST`) and remove one (`DELETE`) add a `{target}` segment at the end. If your code reads the first item in the list, expect the newest setting by creation time.